A data engineer, Ingrid, has inherited a Claude agent written in Python from a colleague who moved teams. She needs a systematic review of whether it was set up properly and wants to know what an automated one would cover.

The Agent SDK Development Plugin includes `agent-sdk-verifier-py`, an agent that verifies Python Agent SDK applications for correct setup and best practices. It checks seven areas:

- SDK installation and version
- Python environment setup (`requirements.txt`, `pyproject.toml`)
- correct SDK usage and patterns
- agent initialization and configuration
- environment and security (`.env`, API keys)
- error handling and functionality
- documentation completeness

The review therefore reaches from dependencies through the code to the documentation. Ingrid can start it by asking:

```
"Verify my Python Agent SDK application"
```